With the new workspaces created, a hotel-concierge chatbot's developer is done administering the Claude Console organization for the foreseeable future. She wants her usual login back and no leftover admin access sitting on her laptop.

Since she has another `ant` CLI profile, cleanup takes two commands. The first reactivates the profile that was active before the `org:admin` sign-in, which for her was `default`. Switching alone leaves the `admin` profile's credential on disk, so the second command logs that profile out by name:

```bash
ant profile activate default
ant auth logout --profile admin
```

The logout revokes the profile's tokens on the server and deletes the credential. She would skip it if she needed that credential for her next admin session. Environment variables are separate: closing the shell where she exported `ANTHROPIC_AUTH_TOKEN` undoes that change.